Kept thinking means the thinking blocks in turns that remain after older history is replaced or removed. On Claude models with preserved thinking, for example Claude Fable 5.1, it fails the prefix check (the test of thinking against the conversation behind it) in four situations. The first is turns retained after a summary your code wrote. The second is turns you hold on to by pausing after compaction at a token threshold. The third is turns Claude produced while your code was summarizing in the background. The fourth is turns that follow a cut. Compaction with preserved thinking is in beta.